**I'm trimming our CMEK key policy for Claude Platform on AWS. Isn't `aws:SourceArn` redundant, since the service principal is specific to our org?**

The principal isn't specific to you. Every organization on Claude Platform on AWS shares `aws-external-anthropic.amazonaws.com`. The `aws:SourceArn` condition restricts that principal's access to workspaces in your organization's AWS account:

```json
"ArnLike": {
  "aws:SourceArn": "arn:aws:aws-external-anthropic:*:<AWS_ACCOUNT_ID>:workspace/*"
}
```

Here `<AWS_ACCOUNT_ID>` is the account that hosts your organization. Keep `aws:SourceArn` on both service principal statements in the AWS KMS policy for your customer-managed encryption key (CMEK): the one allowing `kms:Encrypt`, `kms:Decrypt`, and `kms:GenerateDataKey`, and the one allowing `kms:DescribeKey`.